An open-source maintainer reviews every change Claude Code makes to his library. He can see which lines changed, but when a single variable is renamed in a long line, he struggles to spot the exact word.

Diff colors in Claude Code come in two levels, and a custom theme can set both. The `diffAdded` and `diffRemoved` tokens set the background of whole added and removed lines in file edits and reviews. The `diffAddedWord` and `diffRemovedWord` tokens set the word-level highlight within an added or removed line. He keeps the line backgrounds dark and makes the word highlights brighter, in a JSON file under `~/.claude/themes/`:

```json
{
  "name": "Review",
  "base": "dark",
  "overrides": {
    "diffAdded": "#14532d",
    "diffRemoved": "#7f1d1d",
    "diffAddedWord": "#16a34a",
    "diffRemovedWord": "#dc2626"
  }
}
```

He then selects Review with the `/theme` command.